**I'm running an agent at `xhigh` effort on the Claude API. How much output room should I give it?**

64,000 tokens is the published starting point for `max_tokens` at `xhigh` or `max` effort, and it is also the recommended setting for agentic work in general.

```json
{"max_tokens": 64000, "output_config": {"effort": "xhigh"}}
```

One check comes first: open the Effort parameter documentation and read the part about your target model. A `max_tokens` value recommended there overrides the 64,000. Also confirm that the model accepts `xhigh` with the `thinking` setting you send, since some combinations return a 400. Stream responses of this size, and count any that end with `stop_reason: "max_tokens"` as failed attempts.